Hermoso Ad Research, a read-only plugin in the Claude marketplace, can identify a brand's competitors and then read the ads those competitors are running. It reads them in the ad libraries of three companies: Meta, Google and LinkedIn. The competitor lists it returns are written by an AI model that Hermoso AI runs, and a Hermoso account is required.